**Comparing three groups of Airmail MCP tools**

The Airmail plugin, found in the Claude marketplace, lets a user handle emails, calendars, contacts and more from within Claude. It works through Airmail's MCP server, which exposes individually named tools. Many of those tools can be sorted by what their names refer to: messages, accounts and their settings, or aliases.

| Group | Tool names |
|---|---|
| Messages | `mark_messages`, `archive_messages`, `trash_messages`, `move_messages`, `copy_messages`, `snooze_messages`, `delete_messages`, `add_to_list`, `empty_folder`, `refresh_inbox` |
| Accounts and settings | `get_account_settings`, `update_account_settings`, `get_vacation_settings`, `set_vacation_settings`, `enable_disable_account` |
| Aliases | `list_aliases`, `create_alias`, `update_alias`, `delete_alias` |

The message group is the largest of the three, with ten tools. Seven of them end in `_messages`, and trashing and deleting appear as two separate tools, `trash_messages` and `delete_messages`. The remaining three, `add_to_list`, `empty_folder` and `refresh_inbox`, name a list, a folder and the inbox.

Five tools make up the account group, and four of them come in pairs. Account settings have a `get` tool and an `update` tool, while vacation settings have a `get` tool and a `set` tool. The fifth, `enable_disable_account`, carries both of its actions in a single name.

Aliases have exactly four tools, one each for listing, creating, updating and deleting. The listing tool uses the plural `aliases`, and the other three use the singular `alias`.